To see which parts of a disease area or drug class are crowded and which are underexplored, a user can map the drugs, targets, trials and sponsors active there. DrugBank's listing in the Claude marketplace describes this as running landscape analyses. Claude users do it with the DrugBank plugin, which connects Claude to DrugBank's Biopharma OS knowledge graph.